A weather app team wants Claude to call its radar feed and its forecast feed with one new secret. An older stored secret already covers the radar host, and the developer's attempt to delete it through code gets a `400`:

```text
the credential is read-only; it is changed in claude.ai
```

That is `credential_read_only`. The Claude Tag API (beta, Claude Enterprise organizations only) can neither update nor delete a read-only credential in a Bundle, so the change has to be made in claude.ai.

The overlap itself shows up as `credential_host_in_use` (`409`): a read-only credential covers one of the request's `allowed_hosts`, and `error.details.credential_id` names it. The developer can leave the radar host out of the request, or remove that host from the read-only credential in claude.ai.